**`claudeCode.environmentVariables`**

`claudeCode.environmentVariables` is a Claude Code VS Code extension setting that defines environment variables for chat panel sessions. Its value is a list of objects, each with a `name` field and a `value` field, and it defaults to `[]`. If one of the entries is `CLAUDE_CONFIG_DIR`, give it an absolute path: the extension doesn't expand `~`, and it ignores a relative value.

```json
"claudeCode.environmentVariables": [
  { "name": "CLAUDE_CONFIG_DIR", "value": "/home/dana/claude-config" }
]
```